Clicking through settings every time an engineer joins, changes teams or leaves has worn thin at a ferry operator that built its timetable assistant on Claude. The developer wants a small command-line tool for it.

The Admin API covers membership at two levels of a Claude Console organization. All paths start with `https://api.anthropic.com/v1/organizations`:

```
POST   /invites                                       invite someone
POST   /users/{user_id}                               change a member's role
DELETE /users/{user_id}                               remove a member
POST   /workspaces/{workspace_id}/members             add a workspace member
POST   /workspaces/{workspace_id}/members/{user_id}   change a workspace member's role
DELETE /workspaces/{workspace_id}/members/{user_id}   remove a workspace member
```

Wherever a path ends in `{user_id}`, `POST` changes the role and `DELETE` removes the person. All six requests are sensitive actions because they change who has access, so by default the tool must send an access token with the `org:admin` scope. An API key gets a 403 with `api_key_sensitive_actions_disabled`.